**Why a script must send complete settings for each Claude Code configuration**

Sending only the new key is the mistake to avoid when scripting a change to Claude Code server-managed settings on an Enterprise plan. For every group configuration, and for the catch-all that covers members without one, the script should send everything that configuration holds plus the setting being copied, using a separate request each time. The reason is that stored settings are replaced by what arrives. This replace behavior belongs to the Claude Code Managed Settings API, which is in beta.